`create-deal-from-docs` is a skill in the Radix Underwriting plugin for Claude. It creates a Radix deal and fills it in from whatever the user provides about a property. The input can be an offering memorandum (OM), a flyer, a broker teaser or email, or a property website. It can also be just a rent roll (the list of units, leases and rents) and/or a T12 (a trailing twelve-month operating statement).